**Q: My Zoom Meeting SDK app on Windows joins as an ordinary participant. Local recording saves to my own disk, so I figured it can start recording without asking anyone. Right?**

That's mistaken. Participants who aren't the host need to request recording permission first, as the Zoom plugin's Windows local-recording guide in Anthropic's knowledge-work-plugins repository points out. In the guide's example, a `StartRecording()` call that returns `SDKERR_NO_PERMISSION` leads the app to call `RequestLocalRecordingPrivilege()` on the recording controller, which asks the host for permission. Here `err` is the result of `StartRecording()` and `g_recordController` is the `IMeetingRecordingController`:

```cpp
switch (err) {
    case SDKERR_NO_PERMISSION:
        std::cerr << "No permission to record" << std::endl;
        g_recordController->RequestLocalRecordingPrivilege();
        break;
}
```